The Code Modernization plugin for Claude Code starts its telemetry hooks with a small shell script, and that script handles python problems itself. If python is missing, is the Windows Store placeholder, is too old or crashes, the script reports the situation in numbers, since python cannot report its own absence. When the script finds `python` or the `py` launcher working, it uses that one instead.